**Does `invalid_client` on a Claude sign-in refresh always mean my client authentication is broken? And are my stored refresh tokens now useless?**

Not necessarily, on either count. In signing in with Claude (a beta feature), a failed client assertion does produce `invalid_client` on a refresh, but the same error can appear when **Offline access** is off on the app's **Permissions** tab. Check that setting before you conclude that the assertion is at fault.

If it's off, turn **Offline access** back on. Refresh tokens that were still valid then work again, so keep the ones you have stored. The error that calls for signing the person in again is a different one: `invalid_grant`, which means the refresh token has expired or is no longer valid.